**`DISABLE_UPDATES`, `DISABLE_AUTOUPDATER`, and `CLAUDE_CODE_DISABLE_NONESSENTIAL_TRAFFIC` for Claude Code plugins**

`DISABLE_UPDATES=1`, `DISABLE_AUTOUPDATER=1`, and `CLAUDE_CODE_DISABLE_NONESSENTIAL_TRAFFIC=1` are environment variables that each switch off plugin auto-update in Claude Code. Setting any one of them disables it for every marketplace and hides the auto-update toggle under `/plugin` **Marketplaces**. The exception is when `FORCE_AUTOUPDATE_PLUGINS=1` is also set, as in this combination:

```bash
export DISABLE_AUTOUPDATER=1
export FORCE_AUTOUPDATE_PLUGINS=1
```